# Custom tool calls in Claude Managed Agents

A custom tool in Claude Managed Agents (beta) is a tool that the client application runs. When the agent calls one, the session emits an `agent.custom_tool_use` event, which appears among the events returned by `GET /v1/sessions/{session_id}/events`. The event has an `id`, the tool's `name`, the call's parameters in `input`, and a `processed_at` timestamp. Three more fields are optional: `evaluated_permission`, `evaluation` and `session_thread_id`.

`evaluated_permission` is the server's permission decision for the call, and it takes one of three values.

**`allow`.** The call is waiting for the client to run the tool and send back `user.custom_tool_result`.

**`ask`.** The call is waiting for a `user.tool_confirmation` that names the event's id. If the client allows the call, it goes on to run the tool and sends `user.custom_tool_result` for that same id. The server does not emit a second `agent.custom_tool_use` event after the approval.

**`deny`.** The client must not run the tool. The server closes the call itself with an error result, and a result that the client sends for that id has no effect.

Timing matters as much as the value. A client that sees `evaluated_permission` should act the moment the event arrives. It should not wait for `session.status_idle`, because the session stays `running` while it has other work to do, and an idle event for this call may arrive much later or not at all.

The rule is different when the field is absent. No decision is shown and the server may have refused the call, so the client runs the tool only after a `session.status_idle` event lists the id in `stop_reason.event_ids`.